A stored IAM Identity Center token does not last indefinitely: it can expire, and it can be revoked. When either happens under in-app AWS sign-in, Claude Desktop on 3P with Amazon Bedrock gives the user a route back to the AWS access portal, which opens in the browser after one click in the app. The item to click is the prompt labeled **Sign in again**.